While tidying records, a developer at a meeting-notes company wants to delete and recreate the user profile of an active consulting client. The client has Enterprise Frontier Safeguards (EFS) today and will keep zero data retention (ZDR) on Claude Platform.

As long as the platform still serves the customer, their user profile shouldn't change. When a replacement is really needed, it has to stay within the limit on changes.

The ZDR arrangement also dictates the sequence. One eligibility mark on the user profile covers both EFS and ZDR, and deleting the profile removes that mark. The developer must first move the consulting client to a new user profile that is approved, and only then delete the old one. Deleting first would remove the mark while the client still needs it.